**Q: I'm new to this. I have a JWT and a session name for the Zoom Video SDK. Where do they go when I join from a Windows C++ app?**

They go into a `ZoomVideoSDKSessionContext`, the struct that describes the join. In the Zoom plugin's Windows example from Anthropic's knowledge-work-plugins repository, the code sets `sessionName`, `userName`, `token` and `sessionPassword`, with the JWT assigned to `token`. The values come from global `std::wstring` variables loaded from a config file. The context is then handed to `joinSession(context)` on the SDK pointer `g_sdk`, which returns an `IZoomVideoSDKSession*`. A null return is treated as failure.

```cpp
ZoomVideoSDKSessionContext context;
context.sessionName = g_sessionName.c_str();
context.userName = g_userName.c_str();
context.token = g_jwt.c_str();
context.sessionPassword = g_sessionPassword.c_str();

IZoomVideoSDKSession* session = g_sdk->joinSession(context);
if (!session) {
    std::cerr << "joinSession returned null" << std::endl;
    return false;
}
```